**Q: I came across a `research-agent` demo in Anthropic's agent SDK examples. What does it actually do?**

That folder in the `anthropics/claude-agent-sdk-demos` repository holds the Multi-Agent Research System. You give it a topic, and it coordinates several specialized subagents to research that topic and produce a comprehensive PDF report with data visualizations. A subagent is a helper agent that is spawned to handle one part of the job. The demo has a Lead Agent that coordinates the work, plus three kinds of subagents: Researchers that search the web, a Data Analyst that extracts metrics and generates charts, and a Report Writer that builds the PDF. It is not tied to one subject, so quantum computing and renewable energy trends are both valid requests.